**Q: We have one manifest for the whole company, but I want each person's Claude for M365 traces tagged with their own team. Do I need a manifest per team?**

No. The manifest suits a value shared by everyone. For an `otlp_resource_attributes` value (custom labels on the OpenTelemetry spans and log records sent to your collector) that differs per user, use a bootstrap endpoint or an ID token claim.

With `entra_sso=1`, the add-in sends the user's Microsoft Entra token with each bootstrap request, so your endpoint can return a different value for each user or team. With your own Entra app registration, an ID token claim can also carry a per-user value. The key has no effect when users sign in with a Claude account.